**Q: I just switched models in Claude Code. Is `high` effort on the new one the same as `high` on the old one? Do I even need to touch this setting?**

No, the two aren't equivalent. Claude Code's effort scale is calibrated per model, so the same level name does not represent the same underlying value across models. `high` on Opus 4.6 and `high` on Opus 5.6 share a name, but you can't assume they match underneath.

You often don't need to change anything. An effort level controls how much the model reasons, and each level trades token spend against capability. The default level suits most coding tasks. Adjust it only when you want a different balance between the tokens you spend and the capability you get.